Accrual rates, uses and carryover of paid leave differ among the states that mandate it, with CA, NY, CO and WA as named examples. Parental leave differs for another reason: state paid family leave programs, CA PFL and NY PFL among them, sit as a layer on top of the Family and Medical Leave Act (FMLA). Both statements come from the table of common jurisdictional variance in the `policy-drafting` skill, part of the employment-legal plugin in Anthropic's anthropics/claude-for-legal repository.